When Claude selects the model for a Claude Enterprise chat, the organization pays the chosen model's standard rate for that chat session and nothing extra for the routing itself. Anthropic set out these billing terms on December 14, 2026, in its announcement of the model router that members see in the model picker as Auto.